**File store is configured, so which setting gets files into Kubernetes sandboxes?**

*I gave our self-hosted Claude Managed Agents server a bucket for the Files API. I thought that was all it took for attached files to reach the sandbox. What am I missing on Kubernetes?*

Only on Docker Compose does copying begin as soon as the Files API (in preview on self-hosted servers) is on. Kubernetes needs a separate switch. Edit the sandbox values file of every environment:

- Set `sandbox.files.enabled` to `true`.
- Make `sandbox.workspace.size` large enough for three things together: the session's attached files, its outputs, and its working directory.

Before enabling it, push the `cma-filesync` image and build your sandbox images with your release's scripts and `ant` version. Afterward, upgrade the sandbox Helm chart.